A confidential client is the client type for a Sign in with Claude (beta) OAuth app that has a back end, meaning a server that you run. The back end authenticates the app in one of two ways: with a client secret created in the Claude Console, or with a signed JWT called a client assertion (`private_key_jwt`). No other client type can add Linked billing.